`GET /rest/api/content/{id}/child/attachment/{attId}/download` is the v1 Confluence Cloud endpoint that downloads an attachment's raw bytes. It answers with a 302 redirect, so a curl call needs `-L`. The reference in the confluence-api skill of Anthropic's claude-tag-plugins repository prefers this endpoint to the ad-hoc `/download/attachments/...` URLs, which are deprecated. Below, `${CONFLUENCE_BASE}` is the site's `/wiki` root, and `-u` supplies Basic authentication.

```
curl -L -u email:api_token \
  "${CONFLUENCE_BASE}/rest/api/content/{id}/child/attachment/{attId}/download"
```